Not every assessment is done the same way at every visit. For women of childbearing potential (WOCBP), the pregnancy test is serum-based at screening and urine-based at visits. Height is recorded once, at screening. Interim visits get a directed physical exam, whereas baseline and final visits get a complete one. ECOG/Karnofsky covers performance status, and disease imaging means CT/MRI/PET per RECIST. Claude applies these details when filling the Schedule of Activities table in Anthropic's clinical-trial-protocol skill from the anthropics/healthcare GitHub repository.